The Azure Marketplace terms appear during your first Claude deployment in Microsoft Foundry, before you configure the deployment's settings. You review them, select an industry, and then select **Agree and Proceed**. That button does two things at once: it accepts the terms, and it subscribes you to the Azure Marketplace offer. Claude usage on Foundry is paid for through the Azure Marketplace.